`bootstrapUrl` is the Claude Desktop setting that connects the app to Claude for Government instead of claude.ai. Its value has two parts: the agency's Claude for Government host, then the fixed path `/gateway-api/user/bootstrap`.

```text
https://<claude-for-government-host>/gateway-api/user/bootstrap
```

Claude Desktop takes this string exactly as it was entered. An administrator therefore writes out the whole address, path included, and never the hostname alone.